**Finding where to register a remote machine in Claude Desktop**

To get Claude Code running on a dev box over SSH, start in the **Code** tab of Claude Desktop and look for the control with the tooltip **Environment** or **Runs on**. That control is the environment selector. It may be hidden; in that case, use the first control under the prompt box, the folder menu, and go to **Environments**. From there, choose **Add SSH connection**, expanding **Other machines** if the item doesn't appear right away.